Before the Claude API has attempted any delivery to an OpenTelemetry destination, the Claude Console labels it **No data**. Once attempts begin, the label follows the most recent one: success gives **Healthy** and failure gives **Failing**. A destination that isn't receiving spans at all reads **Disabled**. Hovering over either of the last two shows the error or the reason. The label may be as much as a minute behind, and it appears on the OpenTelemetry settings page in the **Delivery** column.